Which role to grant on Claude Models on Google Cloud (Anthropic managed) depends on what the identity will do. For a service account that sends requests to Claude, the grant on the Google Cloud project is `roles/claude.user`. That role falls short in two situations: calling a path under `/v1/organizations/` (an organization-level route) and opening the Claude Console. Organization-level routes call for `roles/claude.admin`, and no other predefined role opens the Console.